The PowerShell tool in Claude Code, Anthropic's agentic coding tool for the terminal, runs PowerShell commands. Version 2.1.119 allowed those commands to be auto-approved in permission mode. The change matched the behavior of Bash, whose commands could already be auto-approved, so the two shells are handled alike on this point from 2.1.119 onward.